**Identifying the learner when no email address is present**

Some members have no verified email address, so a Claude Academy enrollment from the Admin API can show `actor.email_address` as `null`. You can still tell who the learner is from `actor.user_id`, which matches the user ID in the Admin API's List members response. Both fields exist for only one kind of actor, and Anthropic can introduce other kinds. Before reading either field, confirm that `actor.type` equals `user_actor`, the value used for a member.